**Blocking events from subagents**

Blocking events are the tool calls that can pause a Claude Managed Agents (beta) session until you answer them, such as a custom tool call that needs a result or a call that a permission policy wants confirmed. In a multiagent session, a subagent can be the source of such an event. The server then cross-posts the subagent's blocking event to the session's primary thread, so it is visible there too.